Zendesk serves as an example of the support ticket system in a push-based Claude ticket routing setup. Its part is to trigger your code by sending a webhook event to your routing service. The routing service takes over from there: it classifies the intent of the ticket and then routes the ticket. Running the integration this way needs you to expose a public endpoint.